Every time a retailer's tools team adds something to the company's add-on collection, an administrator has to decide again which employees it is for. He would rather set one rule for the collection and have future additions follow it.

The Claude API's Update Plugin Marketplace endpoint does that:

```
POST /v1/organizations/plugin_marketplaces/{marketplace_id}
```

It sets the default installation setting of one of the organization's own plugin marketplaces. An installation setting says which members a Plugin is for. Every Plugin in that marketplace without a setting of its own gets the default as its organization-wide setting, and this includes Plugins added later, so next month's additions are covered without further calls. The default reaches only Plugins that lack a setting of their own, and the endpoint is for the organization's own marketplaces, as opposed to members' personal ones.